A vendor manager has just seen a contract signed with a new analytics supplier. The company's privacy policy mentions sharing with service providers in general terms, and she asks whether the new name has to appear in it.

The policy-monitor skill of the privacy-legal plugin (GitHub repository anthropics/claude-for-legal) uses this kind of case as its hypothetical for an ADVISABLE update, its label for a policy that is silent but not in conflict. The policy says "we may share data with service providers." A DPA (data processing agreement) was signed with a new analytics vendor. The policy doesn't name the vendor and doesn't exclude it either.

The skill's conclusion is conditional: it is advisable to add the vendor to a named subprocessor list if one is maintained. So she checks whether her company keeps such a list, and a lawyer reviews the drafted addition.